Two engineers at a climbing gym disagree while estimating an operations assistant. It needs a membership lookup of their own design, plus the ability to edit text files. One engineer believes the file editing is ready-made and needs no work on their side.

He is half right. On Claude Platform, both abilities are client tools, which means the gym's application runs each call and returns a `tool_result`. What differs is the author of the schema, the definition of the tool's inputs. For the membership lookup, a tool they define, the engineers write the schema. For the text editor tool, Anthropic publishes the schema and trains Claude on it, as it does for the memory, bash, computer use, and browser use tools.

Their estimate should therefore cover a schema and execution code for the lookup, and execution code alone for the text editor tool.